**`CleanSDK()`: the cleanup function for the Zoom Meeting SDK on Windows**

`CleanSDK()` is the C++ cleanup pattern shown in the Windows Meeting SDK reference of the partner-built Zoom plugin (anthropics/knowledge-work-plugins). It unsubscribes the video and audio raw data helpers, destroys the auth service and then the meeting service, and ends with `CleanUPSDK()`. Every pointer is tested for null before use and reset to `nullptr` afterward.

```cpp
void CleanSDK() {
    // Unsubscribe from raw data
    if (videoHelper) {
        videoHelper->unSubscribe();
        videoHelper = nullptr;
    }
    
    if (audioHelper) {
        audioHelper->unSubscribe();
        audioHelper = nullptr;
    }
    
    // Destroy services
    if (authService) {
        DestroyAuthService(authService);
        authService = nullptr;
    }
    
    if (meetingService) {
        DestroyMeetingService(meetingService);
        meetingService = nullptr;
    }
    
    // Clean up SDK
    CleanUPSDK();
}
```